To keep scheduled deployments from running on outdated schedules after you restore a self-hosted Claude Managed Agents backup from 0.20.0 or later, pause every one; archiving, pausing, or editing done after the backup no longer applies. In the old Compose directory on Docker Compose:

```bash
docker compose exec -T postgres sh -c 'psql -U "$POSTGRES_USER" -d "$POSTGRES_DB" \
    -c "UPDATE deployments SET paused = TRUE, next_run_at = NULL WHERE archived_at IS NULL AND NOT paused RETURNING id"'
```

The same `UPDATE` works on Kubernetes when connected to `<database>` as `<role>`. Record the IDs it returns.